# Decision guide: finding out whether a Claude Code plugin is used

Claude Code sends no usage report to a plugin's author. It records usage on the machine of each person who installed the plugin, so the route to an answer depends on how you are connected to those people.

| Your relationship to the users | Where the answer is |
|---|---|
| You administer Claude Code for their organization | OpenTelemetry events and the Analytics API |
| They are teammates you can ask | Their own Claude Code sessions |
| Neither | Claude Code gives you no usage signal for that plugin |

**If you are the organization's administrator,** use the OpenTelemetry events or the Analytics API. They count plugin installs and skill activations across every machine, so you don't need to ask individual users.

**If the users are teammates,** ask them to check for themselves. Each person's Claude Code shows whether they still use a plugin in four places:

- the `/plugin` panel
- `/skill-doctor`
- `/doctor`
- `/usage`, whose breakdown attributes a share of recent usage to plugins on a Pro, Max, Ultra, Team or Enterprise plan

All four are commands typed at the Claude Code prompt, in a session on the user's own machine. Running them on your machine describes your usage and says nothing about a teammate's.

**If neither applies,** for example because strangers installed the plugin, Claude Code has nothing to show you about how they use it. Usage of a plugin listed in Anthropic's directory is a separate case, covered by the "Track published plugin usage" page on claude.com.